**Q: Doesn't `/copy` in Claude Code always grab the entire response? I only want one snippet, and over SSH it sometimes never lands on my clipboard.**

`/copy` isn't limited to the whole response. It can copy a single code block instead, which covers your snippet.

It also gives you a fallback for SSH. Besides writing to the clipboard, `/copy` saves what it copied to a file and prints that file's path. When the clipboard write doesn't reach your terminal, as can happen over SSH, open the file at the printed path and take the text from there. The `/copy` message alone doesn't confirm that the text arrived on your local clipboard over SSH.